**PreToolUse: blocking versus redacting in Claude Code**

PreToolUse is the Claude Code hook event that fires before a tool call, and it offers two ways to handle a risky command. Blocking returns `permissionDecision: "deny"` and refuses the call. Redacting returns `allow` or `ask` with `updatedInput`, which rewrites the call, for example turning an `sk_live_` key into `REDACTED`, so the command still runs without the secret. A hook is deterministic code at a fixed point in the loop, so it can enforce either rule every single time.